**`base_url` for the Bedrock FIPS endpoint**

The `base_url` field on an Amazon Bedrock upstream in the Claude apps gateway's `gateway.yaml` is what directs model requests to the FIPS endpoint. Set it to `https://bedrock-runtime-fips.<region>.amazonaws.com`, filling in the upstream's region. The environment variable `AWS_USE_FIPS_ENDPOINT=true` is no substitute, because it doesn't move model requests.

```yaml
upstreams:
  - provider: bedrock
    region: us-gov-west-1
    auth: {}
    base_url: https://bedrock-runtime-fips.us-gov-west-1.amazonaws.com
```